A user who receives marked-up changes from a counterparty and wants help going through them can, as of Anthropic's December 16, 2026 announcement, hand that task to Claude. With tracked changes mode in use, each of Claude's edits comes back recorded as a tracked change in the document. The tool that does this work on a counterparty's markup is the Claude for Word add-in.